**I assume the Zoom Apps SDK has one event for someone joining a meeting and a separate one for someone leaving. Which names do I use?**

One event covers both cases: `onParticipantChange`. The Zoom Apps SDK events reference in the partner-built Zoom plugin for Claude describes it as firing when participants join or leave. You tell the two apart with `action`, which is either `'join'` or `'leave'`. The event also supplies `participants`, an array in which each object has `participantId`, `screenName` and `role`.

```javascript
zoomSdk.addEventListener('onParticipantChange', (event) => {
  const { participants, action } = event;
  // action: 'join' | 'leave'
  // participants: [{ participantId, screenName, role }]
});
```

Add `onParticipantChange` to the `capabilities` array of `zoomSdk.config()`, and register the handler only after that call has succeeded.